Someone who needs a presentation while chatting with Claude can simply ask for one in that same conversation. The resulting deck appears next to the chat, ready to be edited, presented or downloaded. This works in four places: Claude on the web, the desktop app, the mobile app and Claude Code. The feature behind it is called Claude Slides.